Runnable code in your own language, a templated agent config, configured environments and tools, and a session loop are what a first agent on Claude Managed Agents (beta) can start from. Claude Code assembles them by interviewing you, and the same conversation covers how Agent configs differ from Sessions. To begin, call the onboarding subcommand of the `claude-api` skill, named `managed-agents-onboard`:

```text
/claude-api managed-agents-onboard
```